**Q: I assumed that locking down MCP servers was the only lever an admin has over Claude Code. We've set our allowlist, so have we covered everything there is to enforce?**

Not necessarily. Restricting MCP (Model Context Protocol) servers is one of several administrative controls that an organization can enforce in Claude Code. Permission rules and sandboxing sit alongside it, as do other admin controls.

The MCP restrictions answer one question: which servers run in your organization. You set them with mechanisms such as `allowedMcpServers` (the allowlist), `deniedMcpServers` (the denylist) and `managed-mcp.json` (a fixed server set). When you decide what to enforce for Claude Code, weigh those restrictions together with permission rules and sandboxing instead of treating the server allowlist as the whole policy.